A typical task finishing in 30% less time cost 3.4 points of score on HLE. On an internal Anthropic set of physics problems, 47% less time cost 14.0 points, and on DRACO, 84% less time cost 13.3 points. All three results come from one change on Claude Opus 5.5: moving the effort parameter, which governs how much the model thinks, calls tools, and self-verifies, from `medium` to `low`. Anthropic ran 3 attempts per task on DRACO and HLE and 4 on the physics set.